**Scheduled tasks for first-draft legal memos**

A scheduled task in Claude Cowork can run a custom skill, such as a user's saved `/research-memo` skill, on new research requests. To create one, ask Claude to set it up or open **Scheduled** in the sidebar. An example request:

```
Set up a scheduled task for weekdays at 9am: check Research/Intake for new requests and run /research-memo on each one, saving the memo to a subfolder named for the question.
```